**One agent that hands work to two others**

Lena builds software for a travel company. She has an agent that researches destinations and another that drafts itineraries, and she has started sketching her own "start helper" and "pass task along" tools for a third agent that would manage them.

She doesn't need to write those tools. In Claude Managed Agents (beta header `managed-agents-2026-04-01`), a coordinator is an agent that delegates to child agents listed in its roster. The roster goes in the `multiagent` argument of `client.beta.agents.create`, with type `coordinator` and the children's ids. The spawn and delegation tools are injected from it automatically.

```python
coordinator = client.beta.agents.create(
    name="trip_planner",
    model={"id": "claude-sonnet-5-5"},
    system="Send the destination to researcher, then pass its report to drafter.",
    tools=[{"type": "agent_toolset_20260401"}],
    multiagent={
        "type": "coordinator",
        "agents": [researcher.id, drafter.id],
    },
    betas=["managed-agents-2026-04-01"],
)
```

In this Python example, `researcher` and `drafter` are the two agents she created earlier.